A steady persona in a Claude application is something the developer has to prompt for deliberately. Take an IT help assistant that is meant to answer employees in the same voice from one conversation to the next. Because Claude plays a role in it, this is a role-based application, and its consistency rests first on a clear statement of what the role is and what personality comes with it. The part of the prompt that carries this statement, and that serves as the base for consistent replies, is the system prompt.